# Design note: footnotes for Claude API citations in a support chat

**Goal.** Show Claude's answer as readable prose with numbered markers, followed by the document passages that support it. The design targets plain text documents sent to the Claude API with citations enabled, and it draws on the PetWorld loyalty program example in the Claude Cookbook citations notebook (Python, `claude-sonnet-5-5`).

**Answer and evidence come from different fields.** A response block's `text` is Claude's wording, so it goes in the chat bubble. The attached `cited_text` is the document's original passage, so it goes in the footnote. The two should not be assumed to match: the example's answer says "Points have an expiration period of 12 months from the date they are earned." while its footnote quotes "Points expire 12 months after they are earned."

**Blocks are joined in order.** The response's `content` lists multiple `text` blocks. Only those asserting something from a document hold a `citations` array and receive a marker. Opening lines, "\n\n" separators and other uncited remarks are rendered without one.

**Footnotes vary in length.** One `char_location` citation, the type used for plain text, may quote one sentence or several adjacent sentences. Of the example's three footnotes, the first has two sentences and the others have one apiece.

**Uncited blocks stay visible.** The example's document carried a `context` field, a note Claude can use but never cite, warning that the article was 12 months old. With `claude-sonnet-5-5` as the notebook's model, Claude closed by saying details may have changed and advising the user to verify them with PetWorld. That final block came without citations, and every quote was taken from the document's `data`. A renderer that displayed only cited blocks would have removed the caution.